Bull, base and bear scenarios, each with a probability and a key driver, belong in a competitive deck only for investment contexts, and they are left out when the user said during Phase 1 scoping that they weren't needed. Three other items are mandatory regardless: hard-to-replicate durable advantages tied to moat categories, hard-to-fix structural vulnerabilities, and a view of current state against trajectory. These rules govern Step 9, synthesis, in the competitive-analysis skill of Anthropic's anthropics/financial-services repository.